**How long does Managed Agents sandbox state last?**

Quick one: how long is sandbox state retained, and is it counted from last use? I assumed it lives as long as the session's history.

**Answer:** Claude Managed Agents (beta) keeps sandbox state for 30 days, and the count starts when the sandbox is created. The reference point is creation, not last use.

Session history follows a different rule. It stays until you delete the session, so a session's history can still be available after its sandbox state has passed the 30-day mark. When you plan around retention, treat the two separately and work out the sandbox window from the creation date.